**RAG mode in Claude projects**

Retrieval Augmented Generation (RAG) mode is offered by Claude projects, and it allows for expanded project knowledge capacity. Project knowledge is the set of documents uploaded to a project for Claude to work with. RAG mode addresses how much of that knowledge a project can hold. A different project benefit, caching, addresses usage limits by making reused content count less than new content while it is still cached.